A customer arrives to change their plan, realizes they were overcharged last month, and also wants to update their payment method, and an AI agent handles all three in a single conversation. Software engineer Clara Park used that example to show what covering the full lifecycle of a request means. She credited better tool calling, longer context, and multi-step reasoning in models for making it possible. The agents she described belong to Delight.ai; they began as plain RAG chatbots and passed through the industry's "deflection era," when AI resolved simple tickets to keep them away from human agents.